Strip a URL down to its hostname before granting a Claude Managed Agents (beta) sandbox access to it. For `https://data.example.com/v2/export`, drop the `https://` scheme and the `/v2/export` path, along with any port, and keep `data.example.com`. To cover all subdomains at once, write a wildcard pattern such as `*.example.com`. The result goes into `allowed_hosts` in the networking config of a cloud environment that uses `limited` mode. Java and PHP developers set it as `allowedHosts`, and C# and Go developers as `AllowedHosts`.